Hana, a QA lead, keeps seeing Claude Code wrap up its work while the test suite is still red. She replies "the tests fail, keep going" several times a day.

A Stop hook can send that reply for her. A hook is deterministic code that Claude Code runs at a fixed point in its loop, and the Stop event fires when Claude wants to end its turn. If her condition isn't met, the hook exits with code 2. That blocks the stop, and standard error is fed back to Claude as context:

```bash
#!/bin/bash
if ! npm test > /dev/null 2>&1; then
  echo "Tests are failing. You're not done yet." >&2
  exit 2
fi
```

The code has to be 2, because exit code 1 does not block. For work handed to a sub-agent, there is a matching SubagentStop event that fires when the sub-agent finishes.